**As reviewing counsel, how can I tell from the ip-legal triage memo what was evaluated and how wide the search really was?**

Two sections of the `fto-triage` memo in Anthropic's claude-for-legal repository show this. Subject records the product, process or feature, the technical detail relied on, the jurisdictions in scope (make, use, sell, offer, import, per § 271) and the timing: pre-launch, near-launch or shipping. Search scope records the databases searched, the query or approach, the date window and the jurisdictions that the search covered. It also lists what wasn't searched, as applicable, such as named-assignee sweeps, SEP (standards-essential patent) declarations, NPE (non-practicing entity) portfolios, design patents and foreign equivalents.